A workbook can be refused by Claude in Excel even when its label has not been identified as a blocked one. This happens when an Enterprise organization has turned on blocking of Microsoft Purview sensitivity labels and Claude is unable to read the label on the workbook. An unreadable label leads to the same result as a blocked label, so the Claude for Excel add-in does not work with the file.